**Four mistaken assumptions about Security posture activities**

Teams that build security information and event management (SIEM) alerts on Security posture activities from the Compliance API Activity Feed can be tempted by shortcuts that fail quietly. Four of them follow.

*"If no activity shows up, nothing changed, and silence is worth an alert."*
Absence proves little. The activity may be late, or the change may be of a kind that the Activity Feed does not record. Write each rule so that a stored activity triggers it.

*"The `actor.service` value tells us when a change was automatic."*
New values can appear in that field, so a match on today's value can stop working. Check `actor.type` instead. The condition `actor.type != "system_actor"` is how the sample rules set automatic changes aside.

*"Activities with values we don't recognize are noise."*
The `control`, `action`, and `status` fields can also gain values. Keep an activity even when no rule lists its value. A new `action` value can record an acceptance of risk, and dropping it would hide a decision that a second person should review.

*"Email addresses are the natural key for our list of attestation managers."*
`actor.email_address` holds the address that the person had when the activity was recorded, so it describes that moment only. Keep the list in the SIEM as `user_id` values and compare against `actor.user_id`:

```sql
actor.type == "user_actor" AND actor.user_id IN allowed_user_ids
```

Here `allowed_user_ids` is your own list, and the expression is true for a person who is expected to manage attestations.